D&B Finance Analytics, according to its Claude marketplace listing, serves finance and credit teams. The listing names five things it lets those teams do: verify businesses, evaluate financial and predictive risk, accelerate credit decisions, monitor portfolio health and take action. This work can happen through AI assistants, agents and enterprise applications. A D&B Finance Analytics license is required.